**The input field after a rewind menu action in Claude Code**

**Summarize from here**, an action in the Claude Code rewind menu (`/rewind`), puts the original prompt of the selected message back into the input field. Restoring the conversation does the same. In both cases you can send the prompt again unchanged or edit it first. **Summarize up to here** works differently: it places you at the end of the conversation, and the input field is empty.